Blocking and staying silent are the only two things a Claude Code hook script can express through its exit code. A `PreToolUse` hook that wants to escalate a tool call to the user for approval needs something richer. It prints a JSON object to stdout and exits 0, which is called structured JSON output. A single hook should stick to one method, either that or exit 2 with a message on stderr.